**Customize > Skills in Claude**

Customize > Skills is the page in Claude that lists all your skills, the packages that give Claude specialized knowledge and workflows. It shows Anthropic skills, which are created, tested, and maintained by Anthropic, along with custom skills you've uploaded. For each one you can see a brief description of what it does and when it was enabled or uploaded. The switch next to a skill toggles it on or off, and a disabled skill isn't available to Claude.